Where should a developer look up the arguments for an Anthropic resource in Terraform? There are two reliable places: the resource's own page on the Terraform Registry, and the `docs/resources/` folder of the repository `anthropics/terraform-provider-anthropic`. For complete configurations that work, the `examples/` folder sits alongside it. A Claude API request body is not a safe template, since the beta provider may use another shape. One case is the list of an agent's tools, where the tool type serves as the key of each `tools` entry, for instance `{ agent_toolset_20260401 = {} }`.